**Issues, tickets and enhancements compared in the DevRev plugin for Claude**

According to its Claude marketplace listing, the DevRev plugin can query and update issues, tickets, enhancements and customer data held in a DevRev workspace. Three of those four categories have tools (named operations Claude can call) that carry their name, and the three sets are not identical.

| Operation | Issues | Tickets | Enhancements |
|---|---|---|---|
| Create | `create_issue` | `create_ticket` | none listed |
| Update | `update_issue` | `update_ticket` | `update_enhancement` |
| Get | `get_issue` | `get_ticket` | `get_enhancement` |
| List | `list_issues` | none listed | `list_enhancements` |
| Count | 4 | 3 | 3 |

Issues have the fullest set, since all four operations appear for them. Tickets and enhancements have three tools apiece, but each lacks a different operation. The ticket group includes a create tool and no list tool, while the enhancement group includes a list tool and no create tool. Update and get are the two operations that all three record types share.

Together these groups account for ten tools. The plugin's full list runs to 14, and the four that do not fit the table are `get_part`, `hybrid_search`, `get_org_user` and `fetch_object_context`. None of those four has "create", "update" or "list" in its name: two begin with "get", one with "fetch", and one is named for search.